A freelance DevOps consultant is setting up an autonomous coding agent for a client. The job that watches session health is denied access to metrics because it runs as a bare AWS user. He needs the workflow edit that repairs it.

The project is the Long-Horizon Coding Agent Demo (anthropics/riv2025-long-horizon-coding-agent-demo, archived after AWS re:Invent 2025). Its LEARNINGS.md says to add `role-to-assume` to the `Configure AWS credentials` step of the `check-session-health` job in `issue-poller.yml`:

```yaml
- name: Configure AWS credentials
  uses: aws-actions/configure-aws-credentials@v4
  with:
    aws-access-key-id: ${{ secrets.AWS_ACCESS_KEY_ID }}
    aws-secret-access-key: ${{ secrets.AWS_SECRET_ACCESS_KEY }}
    aws-region: <REGION>
    role-to-assume: ${{ secrets.AWS_AGENTCORE_ROLE_ARN }}
    role-duration-seconds: 900
```

This works because the IAM user has only `sts:AssumeRole` and `sts:TagSession`, so the job has to act through a role. The edit is not sufficient alone: the assumed role must also hold `cloudwatch:GetMetricStatistics` and `ssm:GetParameter`. `<REGION>` stands for his target AWS region.